After upgrading a Google Kubernetes Engine (GKE) cluster to 1.36.3-gke.1767000, a developer at a meal-planning app is watching the clock. Her workaround is to wait an hour before doing anything more to her self-hosted Claude Managed Agents install, since she can't tell when the new API is ready.

A direct check replaces the guess. In the move from Agent Sandbox `v1alpha1` to `v1beta1`, this command asks for all four resource types at the new version in the sandboxes' namespace, `cma`:

```bash
kubectl -n cma get sandboxes.v1beta1.agents.x-k8s.io,sandboxclaims.v1beta1.extensions.agents.x-k8s.io,sandboxtemplates.v1beta1.extensions.agents.x-k8s.io,sandboxwarmpools.v1beta1.extensions.agents.x-k8s.io
```

She continues with the move as soon as it returns no error. A `conversion webhook` error in the first few minutes calls for a retry. Moving on promptly helps, because sandboxes can stop working from the cluster upgrade until the move ends.